Owner access (beta), the Claude Enterprise custom role permission that grants all of an Owner's admin permissions, has two conditions. The user's role must be set to "Custom," and the user must be in a group assigned to the role that has Owner access turned on. Order matters when moving an existing Owner: changing an Owner's role to "Custom" removes their built-in Owner access, so add them to the group first and change their role afterward.